Client identity and registration is among the subjects that the Model Context Protocol (MCP) Authorization Interest Group treats as in scope. The focus is on operator experience with four things: Dynamic Client Registration (RFC 7591), Client ID Metadata Documents, software statements, and pre-registered clients. Operators who have worked with any of them can report what they found to the group.